Residents of an apartment complex type maintenance questions into a portal, and Jun needs to hand that text to Claude from services in several languages. In a Messages API request the question travels as a user message, and each Anthropic SDK builds one its own way.

The Python and TypeScript SDKs take a plain object with a role and content:

```python
{"role": "user", "content": "How do I reset a tripped breaker?"}
```

The C# SDK has a dedicated type, so no role is written out:

```csharp
new UserMessageParam { Content = "How do I reset a tripped breaker?" }
```

The Go SDK wraps the text in a text block, wraps that block in a user message, and places the result in a `[]anthropic.MessageParam` slice:

```go
Messages: []anthropic.MessageParam{
	anthropic.NewUserMessage(anthropic.NewTextBlock("How do I reset a tripped breaker?")),
},
```

In every language, Jun puts the message inside the request's messages list.